The `event_ids` array in a subagent's `stop_reason` can get ahead of the events that it names. On the primary stream (the session-level stream) of a Claude Managed Agents (beta) session, `session.thread_status_idle` may be delivered before the matching `agent.tool_use`, `agent.mcp_tool_use`, or `agent.custom_tool_use` event. An ID in the array therefore doesn't show that the call's event has arrived, and a `user.tool_confirmation` sent for such a call can return a 400 error.